Imagine a `grep` search whose matches add up to 250,000 characters. Nothing is lost in Claude Managed Agents (beta): the complete result is saved to a sandbox file automatically, and the model sees a shortened preview together with the file path, so it can read everything from that file. This handling applies to any tool output longer than 100,000 characters, which is roughly 25,000 tokens.